**Q: Our most popular skill has zero estimated spend. I assumed every use would put some cost there. What am I missing?**

The `estimated_overage_spend` field covers overage only. Usage covered by included seat allowances bills nothing, so it allocates $0 to the skill. For usage value regardless of funding, the Claude API's Get Skill Usage endpoint (`GET /v1/organizations/analytics/skills`) offers the companion field `attributed_list_price`. Treat `estimated_overage_spend` as an estimate, not a billing number. Its method also differs by product: Claude Code, Cowork and Office Agent spend use request-level skill attribution, while claude.ai chat spend is approximated in proportion to skill-invoking messages. Calling the endpoint requires a Claude Enterprise plan and an API key with the `read:analytics` scope.